Changes to the number of contracted seats on a subscription are tracked in the Claude Compliance API activity feed. The count after the change is the number in `new_quantity`, and the seats that the change added are the number in `added_seats`. The earlier count is in `previous_quantity`, which a parser cannot assume is there, because it can be missing or null. These fields belong to the `subscription_quantity_updated` activity type in `GET /v1/compliance/activities`.